Nadia, a graduate student on a tight API budget, opens the Claude Cookbook notebook "Latency Optimization on the Claude API" and is about to run every cell to confirm she gets the published numbers.

She should know two things first. Running the notebook top to bottom costs about $20 in API credits, so it recommends running cells live only when she wants to experiment with the inputs. The cookbook's folder includes logged runs in `results/`. The second point is that latency changes with service conditions, so results may not replicate from run to run. A full rerun could cost Nadia about $20 and still give timings that differ from the published ones. The notebook's Limitations part lists additional variables beyond API levers that affect latency.